A warehouse scheduling system lets Claude request dock bookings through a function in the Java backend. The booking code accepts only JSON in one exact shape, so the developer is sketching a layer that inspects each request from the model and repairs anything that departs from that shape.

The "strict" mode of Claude's tool use feature addresses this concern. Tool use is the Claude API feature in which a developer describes tools with JSON schemas, and the model can reply with instructions and parameters for calling one of them. Strict mode makes the JSON output from the model follow the JSON schema provided in the input parameters.

For the scheduler, that means describing the booking function's parameters in a JSON schema, supplying that schema with the request, and using strict mode for the tool. The model's JSON then follows the schema that the booking code was written against.